**Q: What actually ships with the settings skill in Anthropic's plugin-dev toolkit, and what do I say to get it to load?**

The plugin-settings skill, which teaches configuration for Claude Code plugins through `.claude/plugin-name.local.md` files, bundles these resources alongside its core SKILL.md:

- **3 examples:** a read-settings hook, a create-settings command and templates.
- **2 reference docs:** parsing-techniques and real-world-examples.
- **2 utility scripts:** `validate-settings.sh` and `parse-frontmatter.sh`.

Skills in plugin-dev list trigger phrases, wording meant to make the skill load reliably. For plugin-settings they include "plugin settings", "store plugin configuration", ".local.md files", "plugin state files", "read YAML frontmatter" and "per-project plugin settings".